Sofia's script fills in forms that an MCP server raises in Claude Code. She builds the answer first and runs a final check afterward, and she wants that check to be able to veto the answer without rebuilding the JSON.

In an Elicitation hook, which Claude Code runs when an MCP server requests user input mid-task, printing a top-level `"decision": "block"` declines the request. The block overrides an `action` in the same output, so this output declines despite its `accept`:

```json
{
  "decision": "block",
  "hookSpecificOutput": {
    "hookEventName": "Elicitation",
    "action": "accept",
    "content": {
      "username": "alice"
    }
  }
}
```

The MCP server receives the same `decline` as for `"action": "decline"`. Sofia should check her version: Claude Code ignored a top-level `decision` from `Elicitation` and `ElicitationResult` hooks from v2.1.105 until the fix in v2.1.284.